**Which parameter tells Claude's compaction how many recent turns to leave alone?**

*I assumed there would be a field inside the `compaction` object for this, but I can't find one.*

There isn't one. In keep-tail compaction (beta on the Claude Messages API, header `compact-2026-09-04`), where the latest turns survive word for word after a summary, the selection happens in your own code. You choose a cut point in your message history. Whatever sits before that point goes into the compaction request to be summarized, and everything from that point onward is kept.

A Python slice is enough to express it:

```python
KEEP_TURNS = 2
split = -2 * KEEP_TURNS
older, recent = history[:split], history[split:]
```

`KEEP_TURNS` is just a variable in your program and is never sent to the API. You send `older` for summarizing and hold on to `recent`.